# Troubleshooting: liveness probes on a Claude Code self-hosted runner

These entries cover the runner, the process that executes Claude Code cloud sessions in a self-hosted environment (public beta on Team and Enterprise plans), and its `GET /healthz` endpoint.

## Runners are restarted when they lose contact with Anthropic

**Likely cause:** the liveness probe reads `last_poll_age_ms` from the `/healthz` body. That field measures the time since the last successful poll, so it climbs whenever the runner can't reach Anthropic, even though the process is alive.

**Fix:** base liveness on the HTTP status code, and move `last_poll_age_ms` into an alert rule.

## A runner is restarted after a brief blip

**Likely cause:** automation restarts the runner as soon as the body's `connected` field reads `false`. One failed poll is enough to produce that value, and the next poll that succeeds sets it back to `true`.

**Fix:** don't restart on a single `false`. The field requires Claude Code v2.1.347 or later.

## The probe passes while polls are failing

**Cause:** this is how the endpoint works. It returns `200 OK` whenever the process is alive, regardless of what the poll loop is doing, so an HTTP probe on it detects only a dead process.

**Fix:** leave the probe alone and detect stalled polling with the alert on `last_poll_age_ms`.

## The endpoint doesn't answer right after launch

**Likely cause:** the runner begins serving `/healthz` on its configured health port only once it has registered and finished its startup checks.